**Permissions and invoices in familiar places**

Hana runs IT operations for a publishing house. Her editors' tooling team wants to use Claude, and she has two questions before approving it: where will she decide who may use it, and where will the charges come from? The company already runs on Google Cloud, and she would prefer to keep working with the arrangements it has.

Claude Models on Google Cloud (Anthropic managed) fits that preference. It is the Claude API, operated by Anthropic, and it divides the two jobs between two Google Cloud services. Google Cloud IAM controls access, and Google Cloud Marketplace handles billing. According to Anthropic, a team that already runs on Google Cloud uses Claude through the access and billing it has. Hana's answer to the first question is Google Cloud IAM, and her finance colleagues should look to Google Cloud Marketplace for billing.